**Q: I assumed every URL in an MCP OAuth flow has to be HTTPS. Does that rule out a `localhost` redirect for my client?**

A `localhost` redirect is allowed. The Model Context Protocol (MCP) authorization specification, version 2026-07-28, requires implementations to follow OAuth 2.1 Section 1.5, "Communication Security", and spells out two rules:

1. All authorization server endpoints MUST be served over HTTPS.
2. All redirect URIs MUST be either `localhost` or use HTTPS.

A redirect URI is the address that the authorization server sends the user agent to during the flow. The `localhost` alternative appears only in the redirect URI rule, and the rule for authorization server endpoints states no such exception. A redirect URI that is neither `localhost` nor HTTPS is not permitted.